A pharmacy chain's administrator connected only safe tools to Claude in Slack, then hears that an analyst's request in a channel drew on the analyst's own connected account. Claude Tag, Claude working in Slack channels, allows this: once a member permits it, their own claude.ai connectors can serve their own requests in a channel, and each one, Slack included, reaches whatever that member's account can. The administrator looks for a master switch, but no organization setting turns personal connectors in channels off entirely. What works is blocking individual connectors under Organization settings › Connectors, since a connector blocked there stays blocked in channels too. Every connector left unblocked must be counted among the tools that stay free of protected health information (PHI).